**My agent reads files one by one. Is there a firmer instruction?**

I've built agents on the Claude API for a while, on Claude 4 and later models. The default amount of simultaneous tool calling isn't enough for my file-reading workload.

**Answer:** Yes. When the default isn't sufficient, the recommended system prompt for Claude 4 and later models is this stronger block, tags included:

```text
<use_parallel_tool_calls>
For maximum efficiency, whenever you perform multiple independent operations, invoke all relevant tools simultaneously rather than sequentially. Prioritize calling tools in parallel whenever possible. For example, when reading 3 files, run 3 tool calls in parallel to read all 3 files into context at the same time. When running multiple read-only commands like `ls` or `list_dir`, always run all of the commands in parallel. Err on the side of maximizing parallel tool calls rather than running too many tools sequentially.
</use_parallel_tool_calls>
```

It covers your case directly, with its three-file example and its rule for read-only commands.